The ap-processor skill in Anthropic's Small Business plugin tags every field extracted from a bill as high, medium or low confidence. High means machine-readable text, or a number that foots (adds up) against the lines. Medium means the value was read from an image but is internally consistent. Low covers glare, cropping, handwriting, or a total that does not foot. Money fields rated low are surfaced by vendor and invoice number, and the skill never uses them to build a payment run until the owner confirms them.